It is the last week of the month, and Devon, a controller at a software company, has a list of jobs: close the books, spot the numbers that moved too much, check spending against the plan, and prepare a summary for the executive team. He asks which of these one tool can handle.

All of them fall within the stated purposes of the financial-statements skill in Anthropic's finance plugin, from the knowledge-work-plugins repository. It is meant for five kinds of work: preparing a monthly or quarterly P&L (profit and loss statement), closing the books and flagging material variances, comparing actuals to budget, building a financial summary for leadership review, and looking up GAAP presentation requirements and period-end adjustments. Devon runs it as `/financial-statements`. The skill does not provide financial advice, and its statements should be reviewed by qualified financial professionals before use in reporting or filings.